**Deployment models in build-mcp-server**

The `build-mcp-server` skill, part of the MCP Server Dev plugin for Claude, recommends a deployment model for a new MCP (Model Context Protocol) server after it has interrogated the use case. It chooses among five options: remote HTTP, elicitation, MCP app, MCPB, and local stdio. An MCP app is a server with interactive UI widgets, and MCPB is an installable bundle of a local server with its runtime.